**Do bias-spotting habits matter if I never discuss politics with AI?**

*I mostly use Claude for work decisions and general research. Can I skip the advice about one-sided answers?*

Keep it, because Anthropic says those tactics are helpful far beyond political conversation. There are five of them: push back when a response feels one-sided, ask for a more nuanced and balanced approach, say that you want an honest discussion, have the AI gather evidence and examine the links yourself, and ask the same questions from different angles. They apply whenever you want to see all sides of an issue, such as weighing two approaches to a project at work. Anthropic's broader recommendation is to apply a discerning eye to all conversations that you have with AI, whatever the subject.